**Claude Tag skill-update pull requests**

A skill-update pull request is how Claude Tag proposes a change to one of its skills. Claude opens it against the skills repository under the Claude GitHub App identity and links it back to the thread that prompted it. A person then handles it like any contributor's pull request, approving, editing, closing or merging it. Admins can also require a second approval on Claude's pull requests, so that a person must approve a change before it reaches the default branch.